# How to build a Python tool with a fixed set of choices

This guide uses the Claude Agent SDK for Python to build a unit converter whose `unit_type` argument accepts only three values.

**1. Write the schema as full JSON Schema.** The short dict form, such as `{"value": float}`, cannot express an enum. Pass a complete JSON Schema dict as the third argument to `@tool` and list the values under `"enum"`. TypeScript developers get the same constraint from `z.enum()`.

**2. Report unsupported input as an error.** When the handler doesn't know the requested pair of units, return `"is_error": True` with a message that names the pair. Claude can then tell the user what went wrong instead of treating the failure as a normal result.

**3. Wrap the tool in a server.** `create_sdk_mcp_server`, imported from `claude_agent_sdk`, places the decorated function in an in-process MCP server.

```python
from claude_agent_sdk import tool, create_sdk_mcp_server

conversions = {"length": {"kilometers_to_miles": lambda v: v * 0.621371}}


@tool(
    "convert_units",
    "Convert a value from one unit to another",
    {
        "type": "object",
        "properties": {
            "unit_type": {
                "type": "string",
                "enum": ["length", "temperature", "weight"],
                "description": "Category of unit",
            },
            "from_unit": {"type": "string"},
            "to_unit": {"type": "string"},
            "value": {"type": "number"},
        },
        "required": ["unit_type", "from_unit", "to_unit", "value"],
    },
)
async def convert_units(args):
    key = f"{args['from_unit']}_to_{args['to_unit']}"
    fn = conversions.get(args["unit_type"], {}).get(key)
    if not fn:
        message = f"Unsupported conversion: {args['from_unit']} to {args['to_unit']}"
        return {"content": [{"type": "text", "text": message}], "is_error": True}
    return {"content": [{"type": "text", "text": f"{fn(args['value']):.4f}"}]}


converter_server = create_sdk_mcp_server(
    name="converter",
    version="1.0.0",
    tools=[convert_units],
)
```

The two checks cover different cases. The enum limits the category, while `from_unit` and `to_unit` remain free strings, so a pair such as meters to feet, absent from this shortened table, takes the error branch.